`between_tools` is the `thinking` type that Claude Sonnet 5.5 uses for "off". Under it the model does not think before responding, and the short updates that it writes between tool calls are returned as thinking blocks. The `disabled` type gets HTTP 400 from the Claude API on Claude Sonnet 5.5. Keeping thinking on at a lower effort is the alternative.

```json
{"thinking": {"type": "between_tools"}}
```